Asking Claude Code "where are the authentication endpoints located?" calls for some digging, but the user cares about the location and not the search. If the main agent handles it, the files read and the tool call results accumulate in the primary context window, Claude's finite working memory. Handing the job off means only a summary comes back and the main context remains uncluttered. For answer-only tasks like this one, delegate to a subagent.